One dollar per attempt for Claude Opus 5.5 and five dollars per attempt for Claude Fable 5.1: that is what allowing longer agent turns added on Anthropic's internal repository tasks. Opus 5.5 moved from $3 USD to $4 USD at list prices, and Fable 5.1 moved from $8 USD to $13 USD as a customer is billed, with a 5-minute prompt cache. The setting that changed was the output cap, raised from 16,384 tokens to 64,000 tokens in Anthropic's cap benchmark.